**Q: I'm drafting a timeline for an enterprise agent. Which parts tend to take longest, and can we shorten them?**

In the experience of Anthropic's forward deployed engineering (FDE) team, the build itself is rarely the long pole, meaning the item that sets the overall schedule. The long poles are environment setup, system access, expert availability, scope definition, and sign-off. The FDE team says teams shorten the timeline in three ways: checking technical readiness before kickoff, naming subject matter experts (SMEs) with time actually allocated, and agreeing acceptance criteria with the approvers up front.